**Escaping and trailing newlines in tool call arguments**

Tool call arguments, the values a model supplies when it calls a tool, can be escaped differently by Claude Sonnet 5.6 than by Claude Sonnet 4.5, Claude Sonnet 4 or Claude Haiku 4.5. Reading them with a standard JSON parser handles the difference. One more change affects only code that comes from Claude Sonnet 4: string values now keep their trailing newlines. Any logic that requires an exact match on such a string should be checked as part of the Messages API migration.